Selecting **Read and write** for a GitHub repository in Claude Tag lets Claude write to it when a **Read-only** level has been blocking it. The symptom is a 403 on a push, pull request, or comment, together with a **Read-only** mark in the **Claude's access** table on the channel's page. Make the change in the place where the level was set, which is either a bundle or a place on the GitHub page.